A security operations engineer already uses Claude in her daily security work but never took an introductory class, and she asks whether she can skip to the more advanced one. Anthropic's "Claude for Security Leaders, Level 2" workshop accepts either background: it is meant for people who have finished Cyber Level 1 or who already use Claude for security work. Her experience satisfies that part. There is a second part as well. Attendees are expected to have a backlog, a scanner or a release process that they want Claude to help with. If her team has any one of those three, she matches the audience that Anthropic describes.